Four separate runtimes are covered in the Zoom plugin's guidance on Contact Center web lifecycles: a Contact Center app running in the Zoom Client, the Web Campaign SDK, the Video Client and Smart Embed. A developer who needs the startup order and events for any of them can find these in a reference titled "Web Lifecycle and Event Model". That reference ships with the partner-built Zoom plugin for Claude, which lives in the GitHub repository anthropics/knowledge-work-plugins.